A computer science student has spent months building typing speed in her editor and asks whether working engineers will still write code by hand when she graduates.

One answer came from Scott Wu, CEO of Cognition, the company behind the AI software engineer Devin. In his Q&A with Anthropic, Wu said he loves typing code but doesn't think people will need to do it "for all that much longer." He reported that, at the time of the conversation, Cognition's engineers didn't type code anymore. As he described it, a person can simply hand agents instructions and prompts and send them off to do the work.

The student should read the two parts differently. What Cognition's engineers did was Wu's report about his own company; the claim that typing code will soon be unnecessary is his prediction.